**Q: I'm fairly new to coding and terminals honestly intimidate me. Is there a version of Claude Code with a normal window and buttons, or do I have to learn the command line first?**

You can skip the terminal by using Claude Code Desktop, which puts a graphical interface on the same engine that the CLI uses. Desktop is the best fit for reviewing changes visually, running sessions in parallel, and managed setup. It includes a diff viewer and an app preview, and on a supported plan it also offers computer use.

For people who are comfortable in a terminal and unsure where to begin, the suggested first step is different: install the Claude Code CLI and run it inside a project directory.